A sales team is switching to Windows laptops with ARM processors, and Yusuf, the company's in-house developer, must package their Zoom-based meeting tool for the new hardware. He expects the same long library list that he used for 64-bit PCs.

The ARM64 list is much shorter. The deployment guide for the Zoom Meeting SDK on Windows, in the partner-built Zoom plugin of Anthropic's knowledge-work-plugins repository, says to remove the `bin/aomhost` directory and then copy eight Microsoft Visual C++ runtime DLLs:

```
msvcp140.dll
msvcp140_1.dll
msvcp140_2.dll
msvcp140_atomic_wait.dll
msvcp140_codecvt_ids.dll
vccorlib140.dll
vcruntime140.dll
concrt140.dll
```

One of these, `msvcp140_atomic_wait.dll`, appears in neither the x64 nor the x86 list, so Yusuf cannot build the ARM64 set simply by trimming his x64 one.